**Work that succeeds locally and still disappears**

An agent rewrites a note in its memory directory, and the `edit` call returns without error. Meanwhile, another session has uploaded a new version of that note to the same `read_write` memory store. At the next sync the worker puts the store's text in place of the agent's. Had the agent deleted the file instead, the worker would have written the store's version back. Either way the agent's change is discarded by conflict resolution in Claude Managed Agents self-hosted sandboxes (beta).